A developer who wants schema-matching JSON from an Opus model on Claude Platform can choose `claude-opus-4-5-20251101`, `claude-opus-4-6`, `claude-opus-4-7` or `claude-opus-4-8`. The choice also includes `claude-opus-5`, `claude-opus-5-5` and `claude-opus-5-6`. Each of these seven models can be given a JSON schema with the request and will answer in that shape, because each supports the structured outputs feature.